**Claude Code says my company's marketplace "cannot be taken back" because its source is unreachable. What does that mean?**

The full message is `Marketplace "<name>", which managed settings declare, stands from another source and cannot be taken back while its declared source is unreachable`. A marketplace is a catalog that Claude Code installs plugins from. Your organization declares this one in managed settings, while your copy comes from another source. Claude Code hasn't replaced your marketplace with the declared one, because it couldn't reach the declared source.

Restore your access to that source, then start a new interactive session so Claude Code can make the replacement. If you don't know what the declared source is, ask your administrator.